**Memory versions in Anthropic's beta API**

Anthropic's beta API for memory stores keeps a history of each memory in the form of memory versions. A memory version is a record of one change. The rule for when versions appear is simple: every change to a memory adds exactly one version. An update that leaves the memory as it was is not a change, so it produces no new version.

The kind of change that a version records is described by the type `BetaManagedAgentsMemoryVersionOperation`, which takes one of three string values:

```
BetaManagedAgentsMemoryVersionOperation = "created" or "modified" or "deleted"
```

Deletion is among those values, which means that removing a memory is one of the changes a version can record, alongside creating and modifying it.

A second type, `BetaManagedAgentsActor`, answers a different question: who performed an operation. It is a union, meaning that any given actor is one of four more specific types:

```
BetaManagedAgentsActor = BetaManagedAgentsSessionActor or BetaManagedAgentsAPIActor or BetaManagedAgentsUserActor or BetaManagedAgentsServiceAccountActor
```

To see the versions held for a memory store, a client sends a `GET` request to the store's `memory_versions` path, replacing the placeholder in braces with the ID of the store:

```
GET /v1/memory_stores/{memory_store_id}/memory_versions
```

The path has a single parameter, `memory_store_id`. These endpoints and types belong to the beta part of the API.